Managing 8,000 app integrations with staff spread over global time zones calls for AI tools suited to distributed work. That was the situation of a fully remote company profiled in an Anthropic case study on Claude Enterprise, which calls it the leading AI orchestration platform: Zapier. To raise productivity across its remote-first team and push AI adoption company-wide, Zapier turned to Claude.